**How does `drop_block_probe.py --json` stop error messages from leaking conversation text, and where do I read the real error?**

Read it on the terminal, where the full text still prints. The JSON report from this preserved-thinking replay probe for the Claude API stores errors in two reduced forms.

A 400 from the conversation check itself, which matches a replayed `thinking` block against the history on models such as Claude Mythos 5.2, is saved as a reconstruction of its fixed form: the block path, the fixed clause and the first-changed-message diagnostic. The server's own line is never stored.

Every other error keeps only its type and field path. API validation messages can echo values from the request, which is the reason for cutting them down.